**Case study: closing December when a chat was retagged**

An eligible Claude Enterprise organization used the beta Usage and Cost Analytics API reports with chat and session tags, which label chats and Claude Code and Cowork sessions outside claude.ai projects. In early January 2027, an analyst set `ANTHROPIC_API_KEY` to an Analytics API key and pulled December 2026's cost per cost code with the Python SDK:

```python
import anthropic

client = anthropic.Anthropic()

rows = client.beta.organization.analytics.cost.list(
    starting_at="2026-12-01T00:00:00Z",
    ending_at="2027-01-01T00:00:00Z",
    group_by=["tags.claude_apps[cost_code]"],
    limit=1000,
)
```

The call covers projects, chats, and sessions. For `CC-4410` it showed $250 USD: a $200 USD project plus a $50 USD chat outside that project, both tagged with the code. The department head had expected $200 USD, the figure from a report by project tag, which counts only project tags and lists the chat's cost with no value.

Hoping to shift the $50 USD elsewhere, the department head asked the chat's author to change its tag. The December total for `CC-4410` stayed the same, because usage keeps its value when someone changes a tag afterward. Moving a chat or session into or out of a project follows the same rule, with an exception for some older usage after a move.

The analyst's last task was the usage that carried no cost code. Starting from the same request, she grouped by `actor` in place of the tag and applied a `claude_apps` filter with an empty value, which in a URL reads `tags[claude_apps][cost_code][]=`. The result identified who had usage that wasn't assigned to a department.